**I thought any warning failed a marketplace validation, but I got warnings and `valid: true`. What's the rule?**

Warnings never make `valid` false. In a marketplace validation report from the Claude Enterprise Plugins API, `valid` is `true` when `marketplace.json` is well-formed and `plugin_errors` is empty.

The two lists mean different things. `plugin_errors` holds one `{name, error, error_code}` for each plugin that validation finds a synchronization would skip. `plugin_warnings` holds one `{name, warnings: [{message, error_code}]}` for each plugin that has warnings. This `plugin_errors` entry, for example, makes a report invalid:

```json
{
  "name": "deploy-helper",
  "error": "The plugin has a top-level bin/ directory.",
  "error_code": "marketplace_sync_bin_directory_not_allowed"
}
```